Copyright infringement has a two-element baseline under 17 U.S.C. § 501 in the element templates for the claim-chart skill, part of Anthropic's claude-for-legal repository: ownership of a valid copyright, and copying of constituent elements of the work that are original. The template cautions that registration, or preregistration, is required before filing an infringement suit, citing *Fourth Estate Public Benefit Corp. v. Wall-Street.com, LLC*, 586 U.S. 296 (2019). It also notes that substantial similarity analysis varies by circuit.